Pratham is one of the world's largest education nonprofits. According to the Claude customer case study on the organization, it was founded in India 30 years ago and reaches millions of children annually. Its programs range from early literacy to vocational training. They operate in nearly every Indian state, and more than 30 countries have adopted them.